After a reorganization, the person who receives a legal team's urgent issues has changed. The deputy counsel who set up the team's Claude plugin months ago needs to swap in the new name, and he has no wish to answer every setup question again.

In the Corporate Legal plugin from the Claude marketplace, the component for this is customize. Its listing describes it as guided customization of the user's corporate practice profile, which lets a user change one thing without re-running the whole cold-start interview, the plugin's initial setup interview. The settings it can adjust include risk posture, escalation contacts, and active modules, which are practice areas such as M&A and Board. The deputy counsel's change is an escalation contact, so he can make that single update through customize and skip a repeat of the interview.